**I'm keen to get going. Shouldn't I just paste my results into Claude and figure out the ground rules as I go?**

The Claude Academy course AI Fluency for Scientists (beta) advises the reverse order. Before you give an AI your work, develop a plan for how you will collaborate with it and decide what data you feel comfortable sharing with it. The course's opening part, "Lay the groundwork," leaves you with an understanding of different approaches to collaborating with AI and with your own rules for what you want to share. Later exercises depend on those rules: the speaking exercise, for instance, asks you to pick a problem that your sharing rules allow you to discuss.